**IP address rules the proxy still needs for Anthropic upstreams and telemetry**

A forward proxy in front of a Claude apps gateway may need to permit `CONNECT` to certain IP addresses even after identity provider traffic has moved to hostnames. The addresses belong to `provider: anthropic` upstreams (inference destinations), the Workload Identity Federation token exchange they use, and the `telemetry.forward_to` destination. The gateway goes on reaching these by IP address when you set `CLAUDE_GATEWAY_IDP_CONNECT_BY_HOSTNAME=1`, the v2.1.331-or-later variable for connecting to the identity provider by hostname.